**My address list has about 800 rows. Is that a problem for importing contacts into TRES with Claude Code?**

It counts as a very large file, so expect a prompt before anything is written. For files of more than 500 rows, the tres-import-contacts skill in the TRES Finance plugin tells Claude to warn you that the import will take a while and to ask for your confirmation. The skill notes that the TRES API has no bulk endpoint, so names and tags are written with separate calls for each contact, run in batches of 10 parallel calls on larger imports. Progress is shown every 25 contacts while it runs.